Code that already stores model names and context-window limits for the first-party Claude API can keep both values when it is pointed at Claude Platform on AWS. A configuration entry of `claude-sonnet-5-6` still selects Claude Sonnet 5.6, and per-model window sizes don't change. The conventions to leave behind are Amazon Bedrock's: an ARN or an `anthropic.` prefix is not part of any model ID on Claude Platform on AWS.